**Precision, recall and F1 inside `evaluate_retrieval` (Claude Cookbook RAG guide)**

`evaluate_retrieval`, a Python function in the Claude Cookbook guide "Retrieval augmented generation", calculates precision and recall for each query. True positives are retrieved links that are also correct. Precision divides them by `len(retrieved_links)`, and recall divides them by `len(correct_links)`; either value becomes 0 if its denominator collection is empty. F1 is handled differently: it is computed a single time, from the average precision and the average recall.

```python
precision = true_positives / len(retrieved_links) if retrieved_links else 0
recall = true_positives / len(correct_links) if correct_links else 0
```